Anthropic named twelve partners on October 26, 2026 that can support nonprofit adoption of Claude, and it described the group as growing. They are Accenture, Boston Consulting Group (BCG), The Bridgespan Group, Civis Analytics, Deloitte, fusionSpan, Idealist Consulting, Myridius, SapienAI, Slalom, v4c.ai, and Vera Solutions. The names accompanied the release of the Claude for Nonprofits plugin.